**Our team has its own conventions that go beyond generic style advice. I assumed the Greptile plugin in Claude Code gave us no way to record rules like that. Is that true?**

That assumption is mistaken. The Greptile plugin for Claude Code lets users define and manage custom coding standards and patterns for their organization. Greptile is an AI-powered code review agent that integrates with GitHub and GitLab, and its plugin is listed on the claude.com marketplace. A team with its own conventions can set them up as standards or patterns and maintain them through the plugin. Searching the organization's coding patterns from Claude Code is supported as well.